The Claude Partner Network gained a small business focus when Anthropic, at the fall release of Claude for Small Business, said it had begun identifying SMB-focused consulting partners and system integrators within it. The first firms named were A.team, AnswerRocket, Bold Tech, Caylent, First Line Software, Grid Dynamics, LightCI, Loka, Praecipio, Rosetree Solutions, and The Agile Monkeys. Anthropic said it planned to add more.